The `tabular-review` skill in Anthropic's `corporate-legal` plugin defines four column types for dates and quantities. `date` returns an ISO date, for an effective date, expiration or termination notice deadline. `duration` returns a number plus a unit, for term length, notice period or survival period. `currency` returns a number plus a currency code, for caps, thresholds, fees and purchase price references. `number` returns a bare number, for counts, percentages and page references.